A health policy graduate student is tracing how one Medicare decision came to apply across the whole country. She needs the final policy, the analysis behind it, what the advisory committee discussed and the evidence reviews, and she has been hunting for each by hand.

The CMS Coverage connector gives Claude four national coverage tools that match those four needs. `search_ncds` finds National Coverage Determinations (NCDs), the official nationwide coverage policies. `search_nca_cals` tracks coverage analyses and letters. `search_medcac_meetings` finds advisory committee discussions, and `search_technology_assessments` finds clinical evidence reviews. After connecting CMS Coverage, she can ask Claude about the service she is studying and gather all four kinds of record in one conversation. The connector covers Medicare Part B only, so Part A inpatient coverage and Part D formularies are out of reach.